# How to Set Up Requests for Claude Tag Bundle Credentials

The Claude Tag API is a beta feature that only Claude Enterprise organizations can use. One of its jobs is managing a Bundle's credentials: stored secrets that Claude Tag applies to the requests Claude sends to specified hosts.

**Step 1: Gather authentication.** Every credential request needs an Enterprise Admin API key together with the Claude Tag API headers. The beta header value for this API is `experimental-claude-tag-2026-10-21`.

**Step 2: Build the base URL.** Credentials belong to one Bundle, so the Bundle's ID is part of every address:

```
https://api.anthropic.com/v1/organizations/claude_tag/bundles/{bundle_id}
```

**Step 3: Append the path for the operation.**

| Goal | Request | What comes back |
| --- | --- | --- |
| Add a credential | `POST /credentials` | The new credential |
| See the Bundle's credentials | `GET /credentials` | A paginated list |
| Inspect one | `GET /credentials/{credential_id}` | That credential |
| Change one | `POST /credentials/{credential_id}` | The updated credential |
| Remove one | `DELETE /credentials/{credential_id}` | Its ID in `bundle_credential_id` |

Adding and updating both use `POST`. The presence of a credential ID in the path is what distinguishes an update.

**Step 4: Write the body for an add.** Three fields are mandatory. `display_name` is a string, `allowed_hosts` is a list of strings naming the hosts that receive the credential, and `auth` is an object carrying the secret and the settings for one credential type. To limit the credential to certain paths, add `path_prefixes`, a list of strings. Leaving it out applies the credential to every path.

**Step 5: Check the outcome.** An add is all or nothing: when the API refuses even one field, no credential is stored. Correct the field and send the whole request again.